`streamablehttp_client` was the earlier name of a function in the Python `mcp` package; version 1.24 renamed it `streamable_http_client`. Code that connects to a Model Context Protocol (MCP) server in order to wrap it as custom tools for a Claude Managed Agents (beta) self-hosted sandbox imports the newer name, so it needs `mcp` 1.24 or later:

```python
from mcp.client.streamable_http import streamable_http_client
```